`timeout`, when overridden explicitly, is one of three ways to suppress the `ValueError` guard in the Claude API Python SDK. That guard rejects non-streaming requests with a large `max_tokens` that the SDK estimates will exceed about 10 minutes. The other two ways both turn on streaming: use the `messages.stream()` helper, or pass `stream=True` to `messages.create()`. The code below uses `stream=True`, with `client` as the SDK client. This form yields raw events and accumulates no final message.

```python
for event in client.messages.create(
    model="claude-opus-5-6",
    max_tokens=64000,
    messages=[{"role": "user", "content": "Write a story"}],
    stream=True,
):
    print(event.type)
```